**Ultra or Team: comparing two upgrades from Claude Max for an API builder**

A Claude Max subscriber who has outgrown the plan's $100 USD of monthly Claude API credits can move to Ultra or to Team. The two paths treat the linked Claude Console organization differently.

| Question | Max to Ultra | Max to Team |
| --- | --- | --- |
| What arrives at the upgrade? | Prorated API credits, immediately | Nothing can be claimed yet |
| What happens to the link? | Credits keep arriving | The link to Max ends |
| What is the ongoing credit? | $200 USD per billing cycle | $20 USD per Standard seat and $100 USD per Premium seat, pooled up to $500 USD |
| Is there a delay? | With Google Play subscriptions, the $200 USD credit comes later, by the next renewal at the latest | A Team owner can claim after 7 days of the Team plan being active |

The Team column applies equally to a subscriber who starts from Ultra: that link ends too, and the same 7-day wait applies. An application that runs continuously needs another source of funds during that window if the credits already received run out or expire.

Neither upgrade is a route to steady tier advancement. Linking guarantees at least the Start usage tier, or at least Build when monthly credits exceed $200 USD. Beyond that minimum, claiming credits doesn't move the tier, and included credits aren't counted toward reaching a higher one. A builder who needs a tier above the minimum can't get there by spending plan credits.